**What playground offered when it replaced Workbench**

Playground became the successor to Workbench in the Claude Console on August 18, 2026, at platform.claude.com/playground. It supported every Messages API parameter, and each run displayed the full SDK request together with the API response. It also came with templates that demonstrate API features, among them web search and code execution.